**We classified our Claude offering as non-promptable at launch. Does that hold for good?**

No, certain product changes call for a new classification. A non-promptable offering reliably limits the instructions to Claude, the output, or both, while a promptable one leaves both open-ended. Classify the offering again before you do any of the following:

* Add a chat box, a custom instructions field, or an API
* Show Claude's output where you previously showed only your own data
* Let people edit or extend a result by prompting
* Accept a new kind of content, such as links or file uploads

The reclassification comes before the change. The outcome sets which customers you can serve and how many user profiles you need.